**Q: I read `"type": "limited"` networking in Claude Managed Agents as a single switch with nothing else to tune. True?**

No, the same object takes additional flags. In a cloud environment's `config`, the `networking` object can pair `"type": "limited"` with two booleans, `allow_package_managers` and `allow_mcp_servers`. This Python example sets both to `True` while keeping the networking type limited:

```python
environment = client.beta.environments.create(
    name="my-dev-env",
    config={
        "type": "cloud",
        "networking": {
            "type": "limited",
            "allow_package_managers": True,
            "allow_mcp_servers": True,
        },
    },
)
```

Watch the nesting, because `type` appears twice. The outer one, `"cloud"`, describes the environment, and the inner one, `"limited"`, describes its networking. Both flags sit inside `networking` beside the inner `type`, not at the top level of `config`.